**Reading the label in the corner of a diagram**

Sometimes the answer to an image question sits in one small area, like a part number near the edge of a wiring diagram. Letting Claude enlarge the relevant region is a proven way to add to the vision performance of Claude Opus 4.5 and Claude Opus 4.6. In tests, image evaluations improved consistently when Claude was able to "zoom" in this way. You supply the capability as an agent skill or as a crop tool, and Anthropic's recipe for the crop tool is available at https://platform.claude.com/cookbook/multimodal-crop-tool.